An orchestra's librarian app answers questions from PDF program books and from rehearsal notes stored as a list of separate entries. The developer adds 1 to every location before display. Entry labels come out right, but page links open one page late.

Citations in the Claude API don't number all locations alike. Page numbers, used for PDFs, start at 1 and are the only 1-indexed location. Content block indices, used for custom content documents, start at 0 and point into the `content` list supplied in that document.

Both kinds of range have an exclusive end. A page range that starts at 4 and ends at 6 covers pages 4 and 5. A block range that starts at 0 and ends at 2 covers the first two entries in the list. The app should leave page numbers unchanged and add 1 only to block indices when showing human-friendly labels.